An agent loop, in Claude's computer use tool, is the program that handles communication between Claude and the sandboxed environment. Each cycle has three moves: Claude requests tool actions, the application runs them, and the results, such as screenshots and command outputs, are returned to Claude. The implementation guidance for this loop is the same for a new `computer_toolset_20260801` integration and for one migrated from the earlier `computer_20251124` tool version, although an existing integration should start with the migration steps.